**Quick one: what do "promptable" and "non-promptable" products actually look like on Claude Platform?**

These are the two classes for an offering that serves your own customers, called end customers. A promptable offering accepts open-ended instructions and returns open-ended output. A non-promptable one reliably limits the instructions, the output, or both.

- **Coding assistant:** promptable. People ask for anything and receive the code Claude writes.
- **Meeting recap:** non-promptable. Only you write the instructions, and people get a summary.
- **Shopping assistant:** non-promptable. People ask freely but get only your listings.
- **Fraud check:** non-promptable. Someone makes a purchase and sees "approved" or "declined."

A limit counts only if your product enforces it. The class matters when you offer end customers Enterprise Frontier Safeguards (EFS) or, on certain models, zero data retention (ZDR).